# Review Notes: Correcting a Draft Explainer on Claude Usage Credits

A writer drafted four statements about usage credits, the pay-as-you-go option that lets Claude Pro, Max, and Ultra subscribers continue after reaching included limits. Each one needs a correction.

**Draft: "Every paid Claude plan has the same five-hour and weekly limits."**
This overgeneralizes. Most paid plans pair a session limit that resets every five hours with a weekly limit. Ultra has a weekly limit, but verified Ultra accounts don't have a five-hour limit. The draft also omits the separate weekly limit for Fable on Max and Ultra.

**Draft: "On Max and Ultra, the included monthly API credits pay for going over the limit."**
The two are distinct. Monthly API credits come with Max and Ultra plans, but they don't apply to usage credits in Claude, Claude Code, or Claude Cowork.

**Draft: "If the limit warning is still on screen, usage credits have failed."**
With usage credits enabled, the notification about approaching the usage limit may remain visible briefly. It becomes "Now using credits" once the next request goes through on credits, and the work carries on.

**Draft: "Usage credits can never be refunded."**
Non-refundable is the general rule, but the draft misses the account changes that lead to a refund. Credits bought directly from Anthropic are refunded when a user upgrades to Team in place, moves a personal account to an organization, or closes it with **Start fresh**, and when the account closes at a domain claim deadline. Credits already used are never refunded. Exceptions also apply where local law requires them or in cases of fraud.